**Bumped my agent's model to `claude-fable-5-2`, touched nothing else, and the save came back 400. It worked yesterday. Ideas?**

Check whether the agent has an advisor. In Claude Managed Agents (beta), the pairing between the agent's model and its advisor (the model the primary thread consults mid-turn) is validated on save. An agent on Claude Fable 5.2 or Claude Mythos 5.2 accepts just two advisor models, `claude-fable-5-2` and `claude-mythos-5-2`. If yours still points at something else, such as `claude-opus-5-6`, the pair is invalid. An update that omits `advisor` keeps the existing one, so change it along with the agent's model:

```json
"multiagent": {
  "type": "multiagent_20261001",
  "advisor": {"type": "enabled", "model": "claude-fable-5-2"}
}
```

Both choices are redacted advisors, meaning your client sees `[{"type": "redacted"}]` in place of the advice.